**I figured the vector search test would be the slow part of the Claude Cookbook RAG evals. Should I plan my time around that?**

It is the other way around. In the recorded Level 2 (Summary Indexing) run of the Claude Cookbook's retrieval augmented generation (RAG) guide, published July 2, 2024, retrieval evaluation covered 100 questions in about 6 seconds, or about 16 items per second.

End-to-end evaluation, which generates an answer and has a judge model grade it, took roughly 4.5 to 5.5 seconds per question. That put the estimate at 7 to 9 minutes for all 100. Those timings came from Claude 3 Haiku generating and Claude 3.5 Sonnet judging.

Running the evaluations in full may hit rate limits depending on your usage tier. Consider skipping the full end-to-end evaluation if you want to conserve tokens.